Noor reruns a script that works with domains for her publishing house's Claude setup in Slack, and it fails with an error about a domain. She wants to tell the possible domain errors apart and see whether any returns an identifier she can record.

In the beta Claude Tag API the domain error codes are `domain_already_exists`, `domain_limit_exceeded` and `domain_read_only`. They appear in the `error_code` field of `BetaDomainAlreadyExistsErrorDetails`, `BetaDomainLimitExceededErrorDetails` and `BetaDomainReadOnlyErrorDetails` respectively.

Only the first has an extra field. `BetaDomainAlreadyExistsErrorDetails` also carries `domain_id`, a string holding the Bundle Domain's identifier, which starts with `apr_`. Noor's script can branch on `error_code` and, for `domain_already_exists`, read and log `domain_id`. The other two objects give her the code alone.